A no-code form builder offers a model dropdown and a switch labeled "always match my fields." The developer wants the switch greyed out where it can't work, and needs exact IDs.

That switch corresponds to structured outputs on Claude Platform. Its supported models are:

* Fable: `claude-fable-5-2`, `claude-fable-5-1`, `claude-fable-5`
* Mythos: `claude-mythos-5-2`, `claude-mythos-5-1`, `claude-mythos-5`, `claude-mythos-preview`
* Opus: `claude-opus-5-6`, `claude-opus-5-5`, `claude-opus-5`, `claude-opus-4-8`, `claude-opus-4-7`, `claude-opus-4-6`, `claude-opus-4-5-20251101`
* Sonnet: `claude-sonnet-5-6`, `claude-sonnet-5-5`, `claude-sonnet-5`, `claude-sonnet-4-6`
* Haiku: `claude-haiku-5-5`, `claude-haiku-4-5-20251001`

Two IDs carry a date suffix and should be copied whole. Support doesn't mean identical behavior: Claude Mythos Preview and models versioned 5.5 or lower have their own response differences, schema rules and complexity limits.